The suggested system prompt for coding tasks in the advisor tool documentation was tested in Anthropic's September 24, 2026, consult check. Claude Sonnet 5.5 acted as executor (the model doing the work) with a Claude Opus 5.5 advisor on 20 SWE-bench Pro problems, one attempt each. The prompt made little difference to how often Sonnet 5.5 consulted. At `high` effort there were no consults with it or without it. At `xhigh`, consults covered 3 problems without the prompt and 4 with it.